An operations analyst named Dmitri wants to know, for each Anthropic Workspace, where copies of its transcripts and Anthropic's safety findings about them are sent. The Anthropic Terraform provider, in public beta, answers through its `anthropic_beta_workspaces` data source. The read-only attribute `items.inference_data_privacy.transcripts_storage` shows where copies of the Workspace's transcripts and its cases go. Cases are Anthropic's safety findings about those transcripts. The attribute's nested attributes are `external`, `internal` and `none`.

Dmitri needs `efs-2026-10-01` in `betas`, because Terraform reads `inference_data_privacy` only with that value, and `transcripts_storage` has a value only if the corresponding feature is enabled. A colleague adjusted one Workspace's setting an hour earlier, so he treats that entry with care: a recent change may not have taken effect yet.